A developer building a trip-planning assistant on Claude Opus 5.5 rewrites the system prompt whenever the traveler picks another city. Midway through conversations, requests start coming back with 400 errors.

The cause is preserved thinking on the Claude API. On Claude Fable 5.2 and 5.1, Mythos 5.2 and 5.1, Opus 5.6 and 5.5, Sonnet 5.6 and 5.5, and Haiku 5.5, changing the system prompt, the tools, or an earlier message can make the thinking that came after it invalid. The request then fails the prefix check, which tests whether what precedes the thinking is still the same, and it can get a 400 error.

The fix is to make the conversation append-only. The developer leaves everything already sent exactly as it was, adds the new city at the end of the conversation, and keeps that addition in the same place on every later request.